Members of a Slack channel may see Claude answer a message that never tagged it, and they all deal with the same Claude, since a channel gets a single one for the whole group. Someone who wants to be sure of a response mentions it, which always draws a reply in places where the feature is on. This shared, ambient behavior is how Claude Tag, Claude's presence in a team's Slack channels, works.